**Q: I've written `path.join(__dirname, "sample.png")` in Node for years. Today, loading an image to send to the Claude API from my TypeScript script, it crashes with `ReferenceError: __dirname is not defined`. Did the SDK break something?**

The Claude API SDK isn't responsible; the module format is. Your file runs as an ES module (ESM), and in ES modules both `__dirname` and `__filename` are undefined. Using either one throws at runtime, which is the `ReferenceError` you hit. For that reason, `path.join(__dirname, ...)` should never appear in an ESM `.ts` file.

If the image sits in the directory you run the script from, drop the join and pass a bare relative path:

```typescript
import fs from "fs";

const imageData = fs.readFileSync("./sample.png").toString("base64");
```

When the path must be relative to the script file itself, derive that directory from `import.meta.url`.